A homemade relay keeps a trucking-school's private lesson-scheduling server in touch with the outside: a script that polls a public mailbox for questions. Its author wants instructors to ask Claude in claude.ai instead, and needs to know how requests would get into the network.

An MCP tunnel in Claude Enterprise replaces the relay by making the private Model Context Protocol (MCP) server a custom connector. The container responsible for the connection is `tunnel-client`, the tunnel client. Running inside the school's network, it presents a connect token, which an Owner creates in claude.ai with the tunnel, and opens outbound connections to Anthropic. It then stays connected.

When an instructor uses the connector, Claude's encrypted request travels down that standing connection to `tunnel-client`, which passes it to the proxy, `mcp-proxy`. The encrypted response goes back the same way. The network must allow the stack's outbound connections.